Bookmarking Unsplash assets while working in Claude relies on a set of four tools, each named for its operation. Adding an asset corresponds to `add_asset_to_bookmarks`, and retrieving bookmarks corresponds to `get_bookmarks`. Deletion has two tools: `delete_asset_from_bookmarks`, whose name refers to a single asset, and `delete_bookmarks`. This bookmark set comes with the Unsplash plugin, which the Claude marketplace lists under the tagline "Find and use free HD images."